**Q: We're building a SaaS product on Claude, and I really don't want customers pasting their Anthropic API keys into our settings page. Is there a way for them to pay for their own usage without us storing keys?**

Yes, this is what linked billing is for. The feature is in beta. A customer links its own Claude Console organization to your app through OAuth, so no key is pasted anywhere. Your platform stores a connection ID in place of the customer's API key. You run Claude on the customer's behalf, and Anthropic bills the customer directly.

Check eligibility before you plan around it. Linked billing works only for customers whose Claude Console organization is billed directly by Anthropic.